Holding `read:org_audit`, a Compliance Access Key can read Security posture data from both places where the Compliance API offers it. One is the Activity Feed, which records changes to attestations on the claude.ai Security posture page. The other is the results endpoint, which returns current control results. Without that scope, the feed takes `read:compliance_activities` and the endpoint takes `read:compliance_org_data`.